**Searching past chats in Claude Desktop on 3P**

Search of past chats lets Claude, in a Chat conversation, find and read the user's other chats and tasks on the same device. It is available in Claude Desktop on third-party (3P) version 19.56994.0 or later, unless the user or the administrator turns it off. Claude doesn't ask first, and what it reads becomes part of the current conversation, which goes to the inference provider. Code sessions are out of its reach.